**A research assistant stuck on an old SDK pin**

Priya maintains a market research tool in Python. She wrote her own scraper to look things up online for Claude, and she now wants Claude to run code and work with uploaded files too. Her project pins the Anthropic Python SDK at 0.50.0.

That pin predates everything on her list. Version 0.51.0 (2025-05-07) added web search capabilities for the Claude API, which covers the job her scraper was doing. The next release, 0.52.0 (2025-05-22), added the Claude 4 models, the Files API, the code execution tool and the MCP connector, which relates to the open MCP standard. Moving to 0.51.0 would give her only web search from this list. To get search, files and code execution together, she needs to raise the pin to at least 0.52.0.